**Q: I was planning to require a client secret from every MCP client and hand out long-lived tokens so users rarely log in. Any problem with that?**

Both parts of the plan need to change. Many Model Context Protocol (MCP) clients are public clients, meaning they have no secret. The authorization server must accept them, and `token_endpoint_auth_methods_supported` in its metadata should contain `none`:

```json
"token_endpoint_auth_methods_supported": ["none"]
```

Access tokens should be short-lived, because a stolen token keeps working until it expires. The authorization server can choose to return a refresh token along with the access token. For public clients it must rotate those refresh tokens. Confirm all three points when you evaluate an authorization server product for an HTTP-based MCP server.